**Worked example: one PHP function that builds clients for several platforms**

A team deploys the same PHP application to different clouds and wants one place that creates the right Anthropic PHP SDK client. Three of its targets use constructors with named arguments:

```php
use Anthropic\Bedrock\MantleClient;

function makeClient(string $target, string $setting): object
{
    return match ($target) {
        'mantle' => new MantleClient(awsRegion: $setting),
        'aws' => new Anthropic\Aws\Client(workspaceId: $setting),
        'google' => new Anthropic\GoogleCloud\Client(workspaceId: $setting),
    };
}
```

The labels and the function name are the team's own. What `$setting` means differs by branch.

For `mantle`, it is an AWS region. `Anthropic\Bedrock\MantleClient` reaches Amazon Bedrock through `bedrock-mantle`, and its constructor receives the region as `awsRegion`.

For `aws`, it is a workspace ID. `Anthropic\Aws\Client` connects to Claude Platform on AWS, is offered in beta, and requires the `aws/aws-sdk-php` package as a soft dependency. Setting `ANTHROPIC_AWS_WORKSPACE_ID` is the alternative to passing the argument.

For `google`, it is again a workspace ID. `Anthropic\GoogleCloud\Client` serves Claude Models on Google Cloud (Anthropic managed), is also a beta client, and requires `google/auth` as a soft dependency. Its environment alternative is `ANTHROPIC_GOOGLE_CLOUD_WORKSPACE_ID`.

Suppose the team later adds Microsoft Foundry. That branch would look different from the other three, because `Anthropic\Foundry\Client` is created through the static method `::withCredentials()` instead of the constructor pattern shown above.